**Claude Code's per-signal endpoint variables under `otlpEndpoint`**

`OTEL_EXPORTER_OTLP_LOGS_ENDPOINT`, `OTEL_EXPORTER_OTLP_METRICS_ENDPOINT`, and `OTEL_EXPORTER_OTLP_TRACES_ENDPOINT` are Claude Code's per-signal endpoint variables. Once `otlpEndpoint` is set in Claude Desktop on third-party (3P), sessions in the Claude and Code tabs ignore these variables in Claude Code's own settings on the device, managed settings included. All signals go to the one `otlpEndpoint` address. Sending signals to different places is done by routing them in the collector.